**`ttlMs`: definition and unit**

`ttlMs` is a field defined in the Model Context Protocol (MCP) proposal SEP-2549 (created 2026-04-09, Final). It is a hint from the server stating how long the client MAY cache the response before re-fetching. The unit is milliseconds and the minimum value is 0. Its semantics are analogous to `max-age` in the HTTP `Cache-Control` header.

```typescript
ttlMs: number & { readonly minimum: 0 };
```

For authoritative requirements, the current MCP specification outranks the proposal's historical text.